Code that reacts to a grading verdict in Claude Managed Agents, which is in beta, needs to know whether the agent is done or about to try again. A session heading to `idle` because its outcome was met is reported as `satisfied`. An agent starting another iteration cycle is reported as `needs_revision`. Three other values are possible as well: `max_iterations_reached`, `failed` and `interrupted`. All five appear in the `result` field of the `span.outcome_evaluation_end` event, and that field tells the client what comes next.